An event-venue support bot reaches a point where it needs two more tools: a ticket lookup declared on the first request with `defer_loading: true`, and a weather lookup never mentioned before.

One Claude API system message can carry both, as `tool_addition` blocks in its `content` array. A `tool_reference` offers an already declared tool by name. A `tool_definition` supplies a new tool in full, which requires the beta header `inline-tools-2026-09-15`:

```json
{
  "role": "system",
  "content": [
    {
      "type": "tool_addition",
      "tool": { "type": "tool_reference", "name": "search_tickets" }
    },
    {
      "type": "tool_addition",
      "tool": {
        "type": "tool_definition",
        "definition": {
          "name": "get_weather",
          "description": "Get the current weather in a city.",
          "input_schema": {
            "type": "object",
            "properties": { "city": { "type": "string" } },
            "required": ["city"]
          }
        }
      }
    }
  ]
}
```

Appending this message leaves the earlier `tools` untouched, so models with preserved thinking keep their prior reasoning valid.